**Q: I'm used to thinking of API calls as fire-and-forget. What does a multiagent session in Claude Managed Agents leave behind, and does self-hosting change the ZDR picture?**

A session is a stateful resource, so its transcripts persist until you delete them. Build deletion into your cleanup if you don't want them kept. As for ZDR (Zero Data Retention), multiagent orchestration, the beta feature in which one agent coordinates others within a session, is not eligible. Self-hosting matters in exactly one case: self-hosted Managed Agents under Legacy ZDR are the exception. Outside that combination, treat the feature as not ZDR-eligible.